**Is it right that someone at Miro saves hours a day with Claude Cowork?**

That matches what Kate Hostetler, Senior Product Marketing Manager at Miro, reported in Anthropic's customer Q&A "How Miro's champions run their week with Claude Cowork." She named three kinds of work that her automations cover: triaging Slack and email, prepping for meetings, and keeping projects documented. Across those, she said, "my automations easily save me several hours a day." The figure is Hostetler's own account of her personal workload with Claude Cowork, the Anthropic product that lets Claude complete tasks autonomously for non-technical knowledge work.